Catalyst by Zoho is a full-stack serverless cloud platform. It has an official plugin for Claude Code, and that plugin carries the same name as the platform, Catalyst by Zoho. The plugin appears in the Claude plugin marketplace on claude.com, where its listing describes it as the "Official Claude Code plugin for Catalyst by Zoho."